**Q: Besides the store ID, what can I set on `anthropic_beta_bedrock_memories`, and where does the output land?**

This data source in the Anthropic Terraform provider has five optional arguments alongside the required `memory_store_id`. They are `betas` (extra values for the `anthropic-beta` header), `depth` (how far below the prefix to list), `max_items` (a cap on the items fetched), `path_prefix` (a filter on memory paths) and `view` (whether each memory includes its `content`). Results come back in `items`, a read-only attribute list, so you read from it and do not assign to it.

```hcl
data "anthropic_beta_bedrock_memories" "notes" {
  memory_store_id = "memstore_..."
  path_prefix     = "/notes/"
  depth           = 1
  view            = "basic"
}
```